**Decision guide: is `/build-zoom-bot` the right Zoom plugin workflow?**

The Zoom plugin under `partner-built/zoom-plugin` in Anthropic's `anthropics/knowledge-work-plugins` GitHub repository gives Claude several slash workflows, each implemented as a skill. The questions below help a developer decide whether `/build-zoom-bot` fits a project.

**Does the project match one of the skill's intended uses?** The skill is meant for automation that does any of the following:

- joins Zoom meetings programmatically
- captures media
- processes live media or transcripts
- reacts to live session data
- combines Zoom's Meeting SDK, RTMS, and backend services

**Is the project something else?** The plugin describes `/build-zoom-meeting-app` as the workflow for an embedded or managed Zoom meeting flow, and `/start` as the place to bring a Zoom app idea and get routed to the right product and build path.

**Are join authority and the auth model defined?** According to `/build-zoom-bot`, designing the bot before these are settled is a common mistake. The plugin has a separate workflow, `/setup-zoom-oauth`, for choosing the auth model, scopes, and redirect flow of a Zoom app.

**Is the job batch transcription or live media?** The skill cautions against treating the two as the same workflow, so the project should state which one it involves.

**What must the bot do?** The workflow begins with Claude clarifying whether the bot has to join, observe, transcribe, summarize, or act, and a developer who has chosen among these five can answer at once.